A technical writer maintains a main instruction file for Claude plus a supporting conventions file. Only the main file changed this week, so he considers listing just that one in Terraform and leaving the other out.

Doing so would drop the conventions file from the new version. In the Anthropic Terraform provider (public beta), the `anthropic_skill` resource manages a Claude skill, and each file in the skill is declared in its own `file` block (a Block Set in the schema). A new version contains only the files declared in the configuration, so every file must be declared. All of them go in one top-level directory, with `SKILL.md` at its root.

```terraform
resource "anthropic_skill" "example_skill" {
  file {
    path   = "sql-style/SKILL.md"
    source = "${path.module}/sql-style/SKILL.md"
  }

  file {
    path    = "sql-style/conventions.md"
    content = "- lowercase keywords\n- one clause per line\n- prefer CTEs\n"
  }
}
```